An administrator has a puzzling ticket: a variable defined in a developer's Claude Code settings works when `claude` runs in a terminal, but seems to do nothing when the session opens from the Claude Desktop app.

This is how the `env` setting, the block of environment variables in a settings file, behaves there. When the Claude Desktop app or a self-hosted environment runner starts a session, Claude Code ignores the `env` value for most variables that are already set at that moment.

The administrator has one lever. In Desktop's local **Code** tab sessions, managed settings from an admin source can still override some of those variables, such as `CLAUDE_CODE_AUTO_COMPACT_WINDOW`. From Claude Code v2.1.314, they can also override some TLS trust variables, such as `NODE_EXTRA_CA_CERTS`. If the ticket concerns such a variable, the value should move into those managed settings.